Two scheduled reads of the Compliance API Activity Feed, a frequent run and a daily re-read, keep a SIEM (security information and event management) system current with Security posture activities. Both use one and the same paging loop against `GET /v1/compliance/activities`, and their look-back windows differ. The frequent run covers the last 4 hours and runs as often as your alerts need, for example every 5 minutes. The daily re-read runs once a day and covers the last 15 days. Because the windows overlap earlier runs, both drop activities whose `id` is already stored.